`handle()` is the request function in Anthropic's sample Python webhook handler for self-hosted Claude Managed Agents workers (beta). It returns a body and a status code, and there are four possible pairs:

```python
return {"error": "signature verification failed"}, 401  # bad signature
return {"status": "ignored"}, 200  # event.data.type is another event
return {"status": "shutting down"}, 503  # canceled
return {"status": "ok"}, 200  # queued work finished
```

The `ignored` reply goes to any verified event whose `event.data.type` is not `session.status_run_started`. The `ok` reply is sent only after the queued work completes.